**Recovering from "The GitHub App preflight failed transiently"**

Claude Code shows this error when a cloud session started from a local repository hits both a failed bundle upload and a temporary failure of its GitHub clone check. Wait a moment and rerun the command. Once the GitHub check passes, the session can start from a GitHub clone, and the failed upload stops blocking the launch. If retries keep failing, read the start of the message, for example `Could not upload repo bundle (<error>)`, which names what stopped the upload. Fixing that cause, when it is something you can fix, lets the session start from your local repository instead.